Claude Managed Agents issues Workload Authorization Grants (WAGs), short-lived per-agent credentials defined by an open standard built on OAuth, from a credential vault. This lets long-running agents reach MCP servers without stored API keys. It is one example of the role of an agent platform under the standard: platforms issue WAGs so agents can operate across an organization with access that its security team can see and control. Support in Claude Managed Agents was a private beta as of December 8, 2026.